**Buying Claude for a company: agent or rep**

A prospect who wants Claude for their company can choose at the outset between speaking with a sales rep and speaking with an agent that can carry them all the way to a completed purchase. Anthropic kept this choice opt-in on purpose, so that it follows the customer's preference. The agent in question is the buying agent, which is powered by Claude and runs on Claude Managed Agents (beta), as Anthropic sales development leader Carl Johnson explained on September 30, 2026.